**Q: The Superdesign plugin ships with a skill that also handles slide decks, not just app screens, right? And is it locked to one model?**

Yes on slide decks, and no on the single model. The Superdesign plugin for Claude includes a skill named `superdesign`. Its description reads, in part, "Design or redesign frontend UI, presentations, and graphics on the Superdesign canvas with a choice of leading AI models." Presentations and graphics sit alongside frontend UI there, and the description offers a choice among models.

The same description also says when the skill applies. It should be used whenever the user wants to design something like a page, a feature, a flow or a slide deck, so a request for a deck falls within its stated scope.